**Browser tool config objects in the Claude Messages API**

`BrowserLeftClickConfig`, `BrowserLeftClickDragConfig`, `BrowserLeftMouseDownConfig`, `BrowserLeftMouseUpConfig` and `BrowserListTabsConfig` are objects in the Claude Messages API that hold config overrides, each for one browser tool. In order, they belong to `left_click`, `left_click_drag`, `left_mouse_down`, `left_mouse_up` and `list_tabs`. They are separate from the tools' input types, such as `BrowserLeftClickInput`, which describe the input of an individual call.